A platform engineer named Ingrid supports a large software consultancy with well over a hundred Anthropic workspaces, and new ones appear every month. She wants trace export from nearly all of them, leaving out one sandbox.

The `workspaces` argument of `anthropic_telemetry_destination`, in the Anthropic Terraform provider, sets which workspaces a telemetry destination covers. `all` covers every current and future workspace. `exclude` does the same but skips the ones listed. On Claude Platform on AWS, both apply to every Region.

Naming each workspace would not work for Ingrid, since a configuration can list at most 100 workspaces. Covering more calls for `all`, or `exclude` with the workspaces to leave out. She chooses `exclude`, with a placeholder standing in for the sandbox's ID:

```terraform
workspaces = {
  exclude = { workspace_ids = ["wrkspc_..."] }
}
```